Before adding a model ID that her package version has no constant for, the developer of a fishing log wants to know how things could break. Her iPhone app asks Claude for typed catch records, and she worries that a model lacking that ability would quietly send back ordinary prose.

That silent fallback does not happen in Claude for Foundation Models, the beta Swift package that offers Claude through Apple's Foundation Models framework on the OS 27 betas. Structured output, which means requesting a `@Generable` type with `generating:`, requires a model whose capabilities include it. When the chosen model's capabilities leave it out, the package throws `LanguageModelError.unsupportedGenerationGuide`.

Every compiled-in `ClaudeModel` constant, such as `.sonnet5` for Claude Sonnet 5, includes structured output. For an ID that is not compiled in, she declares the capabilities herself when constructing the `ClaudeModel`, so that is the case to check. A `catch let error as LanguageModelError` clause receives the error.